After a non-2xx HTTP response from the Claude API, a caller of the Anthropic C# SDK (anthropics/anthropic-sdk-csharp) can read the `StatusCode` and the `ResponseBody` from an `AnthropicApiException`.

```csharp
try { await client.Messages.Create(parameters); }
catch (AnthropicApiException e)
{
    Console.WriteLine(e.StatusCode);
    Console.WriteLine(e.ResponseBody);
}
```

That type is one form of a broader exception meaning the service reported an error. The broader type holds a parsed `ErrorType` such as `OverloadedError`, `RateLimitError` or `InvalidRequestError`, provided the body names one, and is called `AnthropicServiceException`.